# Questions and answers about the Corporate Counsel Plugin

**Can its output be treated as a legal conclusion?**
No. The README of the Corporate Counsel Plugin (`corporate-legal`, part of Anthropic's claude-for-legal repository) says that each output is a draft for attorney review, one that is cited, flagged and gated. The plugin's share of the work is reading documents, applying the user's playbook, finding issues and drafting the memo. In the README's words, "A lawyer reviews, verifies, and decides."

**Does it work with Luminance or Kira?**
The M&A module includes a skill named ai-tool-handoff for that purpose. It provides Luminance/Kira integration, combining bulk extraction with a QA layer.

**Can it brief different audiences on the same deal?**
A second M&A skill, deal-team-summary, produces tiered briefs. The three tiers are exec, deal lead and working team.

**How does it keep separate clients apart?**
The `/corporate-legal:matter-workspace` command manages matter workspaces, each of which isolates one client or matter so that context does not leak across them. The command supports five operations: new, list, switch, close and none.

**Does every user need matter workspaces?**
The command is meant for multi-client private practice only. A firm that handles deals for several clients can create a workspace for each matter, switch among them while working, and close one when the matter ends.